What the customer is asking for, and what the customer is concerned about, are the two things Claude is told to consider when reading a ticket under Anthropic's example routing prompt. The aim is to determine the core intent and needs behind the message through careful analysis. This instruction belongs to a role defined at the very start of the prompt, where Claude is cast as a customer support ticket classification system.